A job that pulls remote session transcripts has two budgets to respect, while a job that pulls local session transcripts has one. The budget common to both is 600 requests per minute, which all `/v1/compliance/*` endpoints share. It is counted per parent organization, and per organization for a standalone Claude Console organization. Remote session endpoints carry their second request budget in addition to this shared Compliance API rate limit.